**`temperature`, `top_p` and `top_k` on Claude Haiku 5.5**

`temperature`, `top_p` and `top_k` are sampling parameters, and setting any of them in a request to Claude Haiku 5.5 can return a 400 error. Anthropic flagged this on October 7, 2026, when it warned that code written for Claude Haiku 4.5 can break on the new model. The same warning covered two more request patterns, each of which can also produce a 400 error on Claude Haiku 5.5: prefilling the assistant message, and manual extended thinking configured with `budget_tokens`.